Claude Opus 4.6, Claude Sonnet 4.6, Claude Opus 5.6, Claude Sonnet 5.6, Claude Mythos 5.2 and Claude Fable 5.2 are missing from one AWS list for adaptive thinking, Claude's per-request control of its reasoning. That list covers the Messages API on Claude Fable 5.1 and 5, Claude Mythos 5.1 and 5, Claude Opus 5.5, 5, 4.8 and 4.7, Claude Sonnet 5.5 and 5, and Claude Haiku 5.5. It belongs to Amazon Bedrock, as distinct from bedrock-runtime.